# Questions and answers on the judgments recorded by `/matter-intake`

*What does the litigation-legal plugin's `/matter-intake` skill ask after the conflicts check?*
In the anthropics/claude-for-legal repository, the skill's uniform intake starts with identification and the conflicts check. Eight steps follow, numbered 3 to 10: source, risk triage, materiality, outside counsel, internal owners, legal hold, key dates and initial posture.

*Can a matter be rated critical?*
Yes, as an overall risk rating. Severity and likelihood each take only high, medium or low, judged against the bands in `~/.claude/plugins/config/claude-for-legal/litigation-legal/CLAUDE.md`. The matrix then yields high, medium, low or critical. Triage also notes a best-estimate damages range and non-monetary exposure, for example an injunction, consent decree, publicity or precedent.

*Is materiality the same thing as risk?*
It is a separate step with its own values, `reserved | disclosed | monitored | none`, set against the house thresholds. A `reserved` matter needs the reserve amount and a note on whether finance has been notified. A `disclosed` matter needs the filing and the footnote location.

*What does the initial posture step produce?*
It produces a single paragraph covering our story, their story and the pivot fact, plus one posture chosen from `fight | settle | investigate | wait`.

*Where do these answers end up?*
They go into `matters/[slug]/matter.md`, where the slug is the matter's short name. The file opens with a work-product header that depends on the user's role. Its sections cover identification, conflicts, risk triage, materiality, outside counsel, internal owners, legal hold, key dates, initial theory and open questions, followed by a table of seed documents and their paths.